**Q: Is the MCP tunnel feature Opus-only? Need the exact model IDs.**

No. MCP tunnels on Claude Platform (research preview on the Claude API, connecting a workspace to private Model Context Protocol servers) support these models:

- Fable: `claude-fable-5-2`, `claude-fable-5-1`, `claude-fable-5`
- Mythos: `claude-mythos-5-2`, `claude-mythos-5-1`, `claude-mythos-5`, `claude-mythos-preview`
- Opus: `claude-opus-5-6`, `claude-opus-5-5`, `claude-opus-5`, `claude-opus-4-8`, `claude-opus-4-7`, `claude-opus-4-6`, `claude-opus-4-5-20251101`
- Sonnet: `claude-sonnet-5-6`, `claude-sonnet-5-5`, `claude-sonnet-5`, `claude-sonnet-4-6`
- Haiku: `claude-haiku-5-5`, `claude-haiku-4-5-20251001`

That makes twenty model IDs across five families. Two of them carry a date suffix that is part of the ID: `claude-opus-4-5-20251101` and `claude-haiku-4-5-20251001`.